`AnthropicAws` is the Anthropic TypeScript SDK client for Claude Platform on AWS, and it is available in beta. It comes from the `@anthropic-ai/aws-sdk` package.

```bash
npm install @anthropic-ai/aws-sdk
```

The client takes a workspace ID, which can be supplied in either of two ways: as the `workspaceId` option passed to the constructor, or through the `ANTHROPIC_AWS_WORKSPACE_ID` environment variable. Amazon Bedrock is a separate integration served by a different package, `@anthropic-ai/bedrock-sdk`.